For a community garden's seed-ordering helper, a volunteer programmer made every browser action hand back the same dictionary with an "ok" flag and some data. The helper runs on `claude-fable-5-1`.

The SDK browser toolset (beta, Python and TypeScript) expects a particular return value from each member of the driver, the `BetaAbstractBrowserToolset20260801` subclass that works the browser:

- `screenshot` and `zoom` return a `BetaScreenshotResult`.
- `navigate` returns a `BetaBrowserNavigateResult`.
- `new_tab` and `switch_tab` return a tab entry, `list_tabs` returns a list of tab entries, and `close_tab` returns nothing.
- `read_page`, `get_page_text`, `find`, `read_console`, `read_network` and `javascript_exec` return a string.
- All remaining members, such as `left_click`, return nothing or a single line of text.

The SDK builds the `tool_result` from that value, so the return type determines what Claude reads.